`stop_reason: "refusal"` is the Messages API value that client code has to handle when it calls Claude Haiku 5.5. The model runs safety classifiers, and these can decline a request. Claude Haiku 5.5 has no server-side fallback, so dealing with a declined request falls to the application. The field to check in the response looks like this:

```json
{ "stop_reason": "refusal" }
```